**My Claude plugin could be useful well beyond my company. How do I distribute it more widely?**

Start by putting the plugin in a Git repository as a folder. From there you have two channels for a wider audience: your own plugin marketplace, or the directory. The options on Claude Team and Enterprise plans called **Share** and **Publish to org** won't get you there, since the first reaches people you name in your organization and the second puts the plugin in your organization's library.